**I'd like automatic retries off across my Ruby app, but one important Claude call should try harder than usual. Can I set this in both places?**

The Anthropic Ruby SDK offers the `max_retries` option, which defaults to 2, at two levels. Passing it to `Anthropic::Client.new` sets the default for all requests, and `0` disables retries. For one call, put it inside `request_options`:

```ruby
# Default for all requests
anthropic = Anthropic::Client.new(max_retries: 0)

# One request
anthropic.messages.create(
  max_tokens: 1024,
  messages: [{role: "user", content: "Hello, Claude"}],
  model: :"claude-opus-5-6",
  request_options: {max_retries: 5}
)
```

Mind the placement: `max_retries` is a direct argument on the client, while in `messages.create` it is nested in the `request_options` hash.